Sam's cleanup job for a podcast network's show-notes agent sends `"metadata": null` to wipe its labels. Afterwards the labels `show` and `season` are still attached, and he suspects a bug in his job.

The job is using the wrong pattern for the beta Update Agent endpoint of Claude Managed Agents on Amazon Bedrock (`POST /anthropic/v1/agents/{agent_id}`). Setting the entire `metadata` field to null does not clear an agent's metadata. The service either ignores the null, or it fails the request with a 400 error and saves nothing.

Deletion works per key: a key set to null is removed. To empty the metadata, Sam names every stored key and sets each one to null:

```json
{"metadata": {"show": null, "season": null}}
```

When a request should leave the metadata alone, he omits the field entirely.